**Q: Which workspace should a customer's Claude API calls go to after they leave EFS? Is it the same one for everybody?**

No, the destination depends on how you'll serve the customer next.

- In the general case, send their requests through your workspace without Enterprise Frontier Safeguards (EFS).
- For a customer moving to zero data retention (ZDR), use the workspace for ZDR traffic, unless the rules for stopping ZDR apply.

Leaving EFS doesn't end the need to identify the customer, so keep sending their user profile ID with the requests. Before you reroute, check whether the workspace without EFS could refuse their requests once their approval ends, and ask the customer first if they hold their own bucket.